Before a visualization is shared, six checks test its accessibility. Series should stay distinguishable without color through patterns, labels, or line styles, and text should be readable at standard zoom. The title should describe the insight and not just the data, while axes carry labels with units. A clear legend must not obscure the data, and the chart should note its data source and date range. Together these form the accessibility checklist in the data-visualization skill of Anthropic's Data Analyst plugin.